When a Slack guest is present in a channel, the beta Claude Tag API has a setting that decides what Claude does there, for every member of the channel and not only for the guest. Channels without Slack guests are unaffected by it. This setting's type is `BetaClaudeTagGuestPolicy`, whose listed variants are `BetaClaudeTagGuestPolicyAllow`, `BetaClaudeTagGuestPolicyRestrict` and `BetaClaudeTagGuestPolicyChannelOnly`. The list is open, since further types can be added.